Ravi ports a data-cleanup agent from Python to TypeScript. He copies over the line that controls on-demand tool loading, and suddenly the agent has lost the environment variables it used to inherit from his shell.

In the Claude Agent SDK, `ENABLE_TOOL_SEARCH` (the variable that controls tool search) goes in the `env` option of `query()`, and the two languages treat that option differently. Python merges `env` on top of the inherited environment, so one entry was enough:

```python
options = ClaudeAgentOptions(env={"ENABLE_TOOL_SEARCH": "auto:5"})
```

TypeScript replaces the subprocess environment with `env`. Ravi must spread `...process.env` to keep the inherited variables:

```typescript
options: {
  env: { ...process.env, ENABLE_TOOL_SEARCH: "auto:5" }
}
```

In both versions, `auto:5` activates tool search when the definitions it can defer reach 5% of the context window.